When a litigation matter carries a reserve, its briefing should state the current reserve and note whether recalibration is overdue, alongside the exposure range and how it has moved since intake. Recent activity is drawn from the event log `history.md`: the last 3-5 entries, newest at the top, with an explicit remark when there is little history. These are the rules for the "Exposure" and "What's changed recently" sections in the `matter-briefing` template of the litigation-legal plugin, in Anthropic's claude-for-legal repository.